A sports news aggregator restricts its lead agent to a handful of league websites. The developer gives a research helper a longer list of permitted sites, hoping that it can reach pages the lead cannot.

That does not work in a Claude Managed Agents multiagent session (beta), because web tool domain lists layer and never widen. A roster agent, meaning an agent the coordinator can delegate to, has its `web_search` and `web_fetch` calls bound by three sets of lists: its own `allowed_domains` and `blocked_domains`, those of every agent that called it, and the coordinator's current lists.

Allow-lists intersect, so only domains permitted by all of them remain usable. Block-lists union, so a domain blocked by any of them is blocked. To let the helper reach an extra site, the developer must permit it in the coordinator's `allowed_domains` as well.